**Reference card: where Claude's web domain restrictions are supported**

Web domain restrictions are the `allowed_domains` and `blocked_domains` lists that limit which hosts Claude's `web_search` and `web_fetch` tools can reach. Support depends on two things: the API and the platform.

| Platform | Messages API | Managed Agents |
| --- | --- | --- |
| Claude API | Available | Beta |
| Claude Platform on AWS | Available | Beta |
| Claude Models on Google Cloud (Anthropic managed) | Available | Beta |
| Claude Models on Google Cloud (Google managed) | Available | Not listed |
| Microsoft Foundry | Available | Not listed |

Every Available or Beta cell covers all models.

**Reading down the columns.** The API sets the status. The Messages API column says Available in all five rows, while the Managed Agents column never says anything stronger than Beta and is filled in for three rows only.

**Reading the Google Cloud rows.** The names look alike, so check the words in parentheses. The Anthropic managed offering has both routes, the Messages API as Available and Managed Agents as Beta. The Google managed offering has a single route, the Messages API, as Available.

**Reading the last row.** Microsoft Foundry matches the Google managed row. A developer on Foundry limits web domains through the Messages API, where the feature is Available whichever model is chosen, and no second API is listed for it there.

To use the card, find the platform first. If both cells in the row are filled, the choice is between an Available feature in the Messages API and a Beta one in Managed Agents. If only the first is filled, plan on the Messages API.